**Which verification step is the hard gate after porting code to `anthropic` 1.x for Python? My lead wants one required check written into the ticket.**

Write down the compile check, which has to pass:

```bash
python -m compileall -q <scope>
```

Here `<scope>` stands for the files or directories you migrated, for example `src/`. Two more runs go alongside it when they are available. If the project has a type checker configured, such as `pyright` or `mypy`, run it, since nearly every missed call site is a type error on 1.x. If the test suite can run without credentials, run that too. So the ticket can list `compileall` as mandatory and the other two as conditional additions.